**Q: If I open one of the matter folders that the regulatory-legal plugin uses, what will I find inside, and what is each file for?**

The matter-workspace skill in claude-for-legal's regulatory-legal plugin lays out each `matters/<slug>/` folder with three files and one optional subfolder. The slug is the matter's short name.

- `matter.md` records the client, counterparty, matter type, key facts and overrides.
- `history.md` is a dated log of events, decisions, drafts and reviews.
- `notes.md` is for free-form working notes.
- `outputs/` holds skill outputs for that matter. Because it is optional, a folder may not have it.

Someone checking who the counterparty is would read `matter.md`, and someone checking when a draft was reviewed would read `history.md`.